**Q: A colleague told me the Livestorm plugin for Claude only registers people one at a time and has nothing for chat. True?**

The tool list on the Livestorm page in the Claude marketplace says otherwise on both counts. It includes `livestorm_bulk_register_people` and `livestorm_list_chat_messages`, and one sample prompt on that page asks Claude to register 50 signups for a webinar. The listed tools for people, tags and chat are these eight:

```
livestorm_bulk_register_people
livestorm_assign_tag
livestorm_get_person
livestorm_list_people
livestorm_get_event_person
livestorm_list_event_people
livestorm_get_session_person
livestorm_list_chat_messages
```

Three of them are "get" tools for a person: the general `livestorm_get_person`, the event variant `livestorm_get_event_person` and the session variant `livestorm_get_session_person`.